**MCP tunnels on Claude Platform: availability**

MCP tunnels on Claude Platform carry traffic to MCP servers that run inside your private network. The feature is in research preview, and trying it begins with an access request at https://claude.com/form/mcp-tunnels. Claude Enterprise is covered separately, in its own documentation titled "MCP tunnels in Claude Enterprise", so an Enterprise customer should follow that material instead of the Claude Platform instructions.